**I thought the cma-dispatcher chart shipped one Role covering both claim modes. Does my upstream Agent Sandbox install get Secret-creation rights it never uses?**

It doesn't. The Role in the cma-dispatcher chart carries the grants for the claim path (`-claim-mode sandbox_claim`), and the direct path's grants are added only when you set this value:

```yaml
platform: gke
```

An upstream Kubernetes Agent Sandbox install therefore never holds verbs that it does not use. Create on `secrets`, get on `sandboxtemplates`, and create and delete on `sandboxes` all belong to the direct path (`-claim-mode direct`), where the dispatcher creates each Sandbox and its nonce Secret itself. The GKE add-on needs that path, because its admission policy bans every kubelet-issued credential in a sandbox pod.